**Can I put Anthropic's published Claude savings percentages straight into our forecast?**

Use them to decide what to try, not as forecast inputs. The measured results in Anthropic's guidance on optimizing Claude cost and intelligence are Anthropic-internal and directional, and they are not guarantees.

The spread shows why. Going without prompt caching cost 1.7 times as much for Claude Haiku 5.5 on short Claude Managed Agents sessions, but 7.3 times as much for a small Claude Sonnet 5.5 bug-triage agent. Showing an agent the elapsed time saved anywhere from 7% to 47% of run time. Measure each lever on your own workload and forecast from those numbers.